Intending to cut Claude off from a parts catalog, an engineer at a bicycle-sharing company removed the read-only permission for that host. Afterward, Claude's `POST` requests to the catalog went through, although they had been refused before.

The removed rule was an allow domain entry in a Claude Tag Bundle, handled by the Claude Tag API (beta, Claude Enterprise organizations only, beta header `experimental-claude-tag-2026-10-21`). While an entry names a host and allows only some methods, unmatched requests to that host are refused. Once it is deleted, the remaining entries, the credentials, and the environment (the sandbox Claude works in) decide access. Here the environment allowed the host.

Deleting a block entry carries the same risk: removing either kind can widen Claude's access, because the environment might allow requests that the entry stopped. Review the other entries, credentials, and environment setting before deleting.